Claude Mythos 5.2 is restricted to organizations that Anthropic has verified through one of its verification programs. The Cyber Verification Program is one example of such a program. There are two ways to request access: apply to the program that covers your use case, or contact your account team. The model has the same capabilities as Claude Fable 5.2, which all customers can use on the Claude API.